Continuing a Claude Code session on your machine from a phone or another browser takes a subscription, and an API key won't do. Pro, Max and Ultra subscribers are eligible, as are Team and Enterprise members. On those last two plans the capability can't be used until an Owner visits Claude Code admin settings (claude.ai/admin-settings/claude-code) and enables it. The toggle there is the one for Remote Control, the name of this feature.